A security engineer at a software consultancy runs a script that reads plugin data from the company's Claude Enterprise organization. After hundreds of list and retrieve calls, she opens the Activity Feed, the Compliance API's record of events, and finds no trace of them. She suspects that her log ingestion is broken.

The absence is expected. Among the read calls of the Admin API's Plugins API, the Activity Feed can record just one: downloading a plugin's files from a member's personal marketplace. That download is logged as `claude_plugin_archive_accessed`. Listing or retrieving plugins, versions and marketplaces, and listing installation settings or shares, are not reads that the feed records.

To watch for downloads from personal marketplaces, she can match on `claude_plugin_archive_accessed` in her ingestion. Reading the feed needs a key with `read:compliance_activities` or `read:org_audit`.